**Explanatory Output Style: a deprecated style rebuilt as a plugin**

Explanatory Output Style is a plugin in the Claude marketplace. Its purpose is to add educational insights to Claude's responses, and those insights cover two subjects: the implementation choices made in the code and the patterns found in the codebase. The name comes from an earlier feature, the "Explanatory" output style, which is deprecated. The plugin mimics that style and recreates its functionality in a different form.

That form is a session hook. A hook, in this plugin, is a component that runs at a particular event, and the plugin includes one named SessionStart, which runs when a session starts. Because the behavior is tied to that event, a user who has installed the plugin does not switch it on by hand each time. Every new session activates it automatically.

The scope of the teaching is narrow. According to the plugin's marketplace listing, the insights address three things:

- implementation choices that are specific to the user's own codebase
- pattern conventions
- design trade-offs

Generic programming concepts fall outside that scope. The insights are meant to teach a developer about the particular project being worked on, and they are not intended as general lessons in how to program.

In summary, the deprecated "Explanatory" output style is the origin of the behavior, the SessionStart hook is the mechanism that turns it on, and the user's codebase is the subject of the explanations.